**How a hook request's length is set in Claude Code**

The body of a hook's request determines that request's length in Claude Code from release 2.1.326 onward. A configured `Content-Length` value is therefore disregarded, and so is a configured `Transfer-Encoding` value. Anthropic's changelog lists this as a change to HTTP hooks, applying to those two names when they appear in the `headers` setting.